**Shift+Tab in plan mode**

Shift+Tab gained a role in plan mode with Claude Code 2.1.2, released on January 9, 2026. In that mode, pressing the keyboard shortcut quickly selected the option labeled "auto-accept edits". The addition was specific to plan mode and gave users a single key combination for picking that option from the keyboard.